**Q: All the plugins available around Cowork are written by Anthropic itself, aren't they?**

They aren't. As of Anthropic's February 24, 2026 announcement, other companies had also built plugins for joint customers to explore. The companies Anthropic named were Slack by Salesforce, LSEG, S&P Global, Apollo, Common Room, and Tribe AI. Tribe AI's contribution included the Brand voice plugin, which distills a brand's voice into guidelines. A plugin, in Anthropic's description, turns Claude into a specialized agent for a role or department, and admins can also build their own from starter templates or from scratch.